**Two workload shapes, one starting cell**

An eval-driven cost-reduction search for a Claude application looks for the cheapest configuration that still clears a pre-registered quality floor. The candidates form a grid with model tiers as rows and effort levels (low to high) as columns, and each combination is a cell. A staircase walk explores this grid by stepping down a tier after a pass and right to higher effort after a fail.

Before the grid spends anything, a round-0 diagnostic classifies the workload on three signals. Two are already paid for: the baseline repeats that were run to measure eval noise have transcripts showing the output-token share and the turns per task. The third, effort sensitivity, needs one or two cheap cells on the old model at a different effort.

| Signal | Shape A | Shape B (exception class) |
|---|---|---|
| Token mix | Output-heavy | Input-heavy |
| Turns | Multi-turn | Single-shot |
| Response to effort | Sensitive | Flat |
| Expectation | Winner near the top rows' low cells | Quick descent through the tiers |
| Repeat budget | Top rows, low effort | Bottom rows |

Shape B is the exception because per-token price dominates its cost. That might suggest starting such a workload lower in the grid, but the diagnostic decides only where repeat runs are spent. Both shapes enter at the top-left corner, the highest cost-plausible new-generation tier at low effort.

The corner is fixed because of how results prune the grid. At the top left, a pass eliminates cells in one direction and a fail eliminates them in the other. At the bottom left, a fail leaves a higher tier and a higher effort both open, with no way to choose except probing both.